The medium-freedom level in an Agent Skill fits three conditions: a preferred pattern exists, some variation is acceptable, or configuration affects behavior. Its form is pseudocode or a parameterized script, as in this Python example:

````markdown
## Generate report

Use this template and customize as needed:

```python
def generate_report(data, format="markdown", include_charts=True):
    # Process data
    # Generate output in specified format
    # Optionally include visualizations
```
````

The template gives Claude the preferred pattern, while the lead-in sentence permits adjustments to it.